A hobbyist building a tabletop-game assistant finds a ready-made YAML agent template on a forum. He plans to feed it directly to `ant`, the command-line tool for the Claude API, on the assumption that a configuration document is inert text.

It can do more than he expects. The `ant` CLI expands file references inside a document passed on stdin. A file reference is a path that starts with `@`, such as `@./notes.txt`. For each one, the CLI reads the named file and sends its contents as part of the request.

That behavior is useful in his own documents, but a stdin document is able to name any file that his user account can read. The rule is to use one only when he trusts its origin as much as what he types on his own command line. A stranger's template does not meet that bar.